Grocery chains license a meal-planning assistant from a small software company, which calls Claude for them from its Google Cloud project. The company would like any prompts and responses that are retained to sit in storage it owns.

Enterprise Frontier Safeguards (EFS) fits this goal on Claude models on Google Cloud (Google managed). EFS can be offered by platforms, which are companies that serve Claude to their own customers from a Google Cloud project. Those customers are called end customers. Here the software company is the platform, and each grocery chain is an end customer. With EFS on, retained prompts and responses go into a Cloud Storage bucket in the platform's own project.

EFS is in beta, a stage that Google Cloud labels Preview. It must not be used for traffic that includes protected health information (PHI).